A sales operations manager spends part of each week chasing contracts. She asks the legal team for new agreements, follows up on requests she has already sent, and hunts for terms in deals signed earlier. Her company already uses Claude, and she wonders whether any of this can happen there.

The LinkSquares plugin, listed on the Claude marketplace at claude.com/marketplace/plugins/linksquares, is aimed at this kind of work. Its listing says it automates legal intake and contract intelligence, and it names three things a user can do directly from Claude: create agreements, manage legal requests, and search contract data. Each of her chores maps onto one of those three. To get started, she opens the listing and selects its "Add to Claude" link, which opens in a new tab.